Organization instructions on Claude Team and Enterprise plans can be removed entirely from the same place where they're written. Someone with at least an Owner role opens the Organization instructions section, clears everything from the text area, and clicks "Save changes." As with other changes to these organization-wide instructions, it may take up to an hour for the update to take effect across Claude products.